Fullscreen in Claude Code gained four display features in version 2.1.353, none of which apply on third-party providers. Image thumbnails appear in the transcript in Ghostty and kitty and enlarge on click. Tooltips show a link's address on hover. A hand pointer appears over buttons and links in Ghostty, kitty and foot. Dialogs such as `/model` dim the transcript behind them. Two settings turn features off, the first for thumbnails and the second for dimming:

```bash
CLAUDE_CODE_IMAGE_THUMBNAILS=0
CLAUDE_CODE_DIM_BEHIND_DIALOGS=0
```